`BetaStopDetails` is a union of ten types in the Claude API's beta Messages reference, among them `BetaRefusalStopDetails`, `BetaPauseStopDetails` and `BetaMaxTokensStopDetails`. `BetaStopReason`, defined in the same reference, has ten values, which include `"end_turn"`, `"max_tokens"` and `"stop_sequence"`.

```
BetaStopDetails = BetaRefusalStopDetails or BetaPauseStopDetails or BetaMaxTokensStopDetails or 7 more
BetaStopReason = "end_turn" or "max_tokens" or "stop_sequence" or 7 more
```